**RailCore plugin: can it alert me on PNR changes?**

Yes, through its `track-my-trip` skill. In the RailCore plugin for Claude, that skill tracks an Indian Railways PNR, the record that identifies a passenger's booking, with RailCore. Once a PNR is tracked, you get alerts when its status, chart or platform changes. The same skill handles the housekeeping as well: it can list the trips you are tracking, and it can stop tracking one of them when you no longer want alerts for it.